**Turn off risk detection** stops the agent review checks in self-hosted Claude Managed Agents, and you find it under **More actions** in the console. Disabling the feature on the server takes more work. First resume any paused agents that you want to run again, because the console can't resume them afterward. Then set `serve: false` under `risk_detection` in the settings file and apply the change. On Docker Compose, also delete any `CMA_RISK_DETECTION__SERVE` line in `.env`, which overrides the file, and follow the Docker Compose restart step.